**Q: Share ended. How do I clean up a canvas subscription in the Zoom Video SDK on Windows?**

The Canvas API example in the Windows Video SDK guide of the Zoom plugin, a partner-built Claude plugin in Anthropic's knowledge-work-plugins repository, does it in three steps. It looks up the share action (the object for that share stream) in `activeShares_`, its map of active shares, and returns if it isn't there. Next it gets the canvas and, if that isn't null, calls `unSubscribeWithView` with the window handle `shareWindow_`. Finally it erases the map entry.

```cpp
auto it = activeShares_.find(pShareAction);
if (it == activeShares_.end()) {
    return;  // Not subscribed
}

IZoomVideoSDKCanvas* shareCanvas = pShareAction->getShareCanvas();
if (shareCanvas) {
    shareCanvas->unSubscribeWithView(shareWindow_);
}

activeShares_.erase(it);
```

The example runs this code on `ZoomVideoSDKShareStatus_Stop`.